**The `ant-did` file**

`ant-did` is a file in the application-data directory of Claude Desktop on third-party (3P). It holds a random identifier for the device and OS user account, which the app generates the first time it launches in 3P mode. The value contains no name and no email address. If a person signs in to Claude or Claude Console from the app, however, Anthropic can link the identifier to that account or to its organization.